**How `"01xundefined"` reached a port unflagged**

For a string starting with a control character, toml 0.10.2's Python encoder crashes, but the rulebook-guided TypeScript port, Translation A, silently concatenated `undefined` and raised no flag:

```
Python: _dump_str('\x01') → IndexError
A:      "01xundefined"
```

JavaScript yields `undefined` for an out-of-bounds index where Python raises. The proposed fix was a rulebook rule in section S2: where the Python access can raise, the translated index or `.at()` call either throws through an explicit bounds check or gets a marker. That proposal is Amendment 2 of the run1-toml difference report in Anthropic's code-migration-kit-with-claude-code repository.